The allowlist in Claude for Legal's `legal-builder-hub` plugin is a gate on where community skills come from. It covers registries, publishers, connectors and licenses. By default it is restrictive, and switching to permissive mode is an explicit choice. A user who is not a lawyer gets routed to their attorney contact instead of being shown an "install anyway" button.